**Is Anthropic's "How to ship and scale agents with Claude Managed Agents" webinar just slides, or do I actually build something?**

You build something. "How to ship and scale agents with Claude Managed Agents" is a hands-on workshop in webinar form, and it is available on demand. Participants build an agent live on their own laptop. The project is a working incident-investigator agent, which you build and ship on Anthropic's Managed Agents platform. The featured speakers are Isabella He of Applied AI at Anthropic and Eric Liu, Product Manager at Notion. Because the work happens on your machine, the workshop asks you to prepare beforehand by cloning its repository and having your Anthropic API key ready.